Managed Agents is outside the reach of thinking titles. On the Claude Messages API, these beta status lines are requested through `thinking.display`, but an agent has no `thinking` field, which leaves nowhere to put a display setting. The Messages API is therefore the only API that offers them. A developer who needs to know how a Managed Agents agent is getting along follows its session events instead.